**Q: I removed our authorization server from Claude Tag, yet its address still shows up under Gateways and still counts toward the limit. Bug? I'm trying to move the server to a new address.**

That's expected. Connecting an authorization server registers its audience address (the **Issuer URL**, or the token endpoint if you left that empty) as a gateway, and removing the server leaves that registration in place. To free its slot in the limit of 5 registered gateways, also click **Remove** in that address's row of the **Gateways** table on the **Federated agent access** page.

Changing the address takes both removals: the server from the **Authorization servers** table and the audience address from the **Gateways** table. After that, connect the server again with the new address.